# Briefing: what the campaign-plan skill delivers

**What it is.** Campaign-plan is a skill in the Marketing plugin, published in Anthropic's knowledge-work-plugins GitHub repository. Its output is a full campaign brief with objectives, audience, messaging, channel strategy, content calendar, and success metrics. The intended uses are product launches, lead-gen pushes, awareness campaigns, week-by-week content calendars with dependencies, and translating a marketing goal into a structured plan that can be executed.

**How the brief is ordered.** It has ten sections:

1. Campaign Overview
2. Target Audience
3. Key Messages
4. Channel Strategy
5. Content Calendar
6. Content Pieces Needed
7. Success Metrics
8. Budget Allocation (only if a budget was provided)
9. Risks and Mitigations
10. Next Steps

**Who the campaign addresses.** Target Audience describes a primary segment and, if applicable, a secondary one. It records their pain points and motivations, along with the channels, communities, and publications where they spend time. Buying stage is also identified, as awareness, consideration, or decision.

**What the campaign says.** Key Messages opens with a core message of one sentence, followed by 3-4 supporting messages tailored to the audience's pain points. Variations by channel are added if different tones are needed. Each message comes with proof points, meaning evidence that supports it.

**What has to be made.** Content Pieces Needed is an inventory of every asset that the campaign requires. An entry gives the asset's name and type (blog post, email, social post, ad creative, or landing page, among others), briefly describes what it should contain, marks it must-have or nice-to-have, and suggests a timeline for creating it.